`modelcontextprotocol/experimental-ext-tool-annotations` is the GitHub repository of the Model Context Protocol (MCP) Tool Annotations Interest Group. It is an experimental repo, found at https://github.com/modelcontextprotocol/experimental-ext-tool-annotations. Implementation work such as SDK features or reference implementations may be explored there, although that work is out of scope for the group and is not its primary purpose.